Excluding particular tools as URL sources for `web_fetch` takes a list of at least 1 and at most 128 entries, with no name repeated. A configuration that wants to exclude nothing cannot send an empty list, which is rejected, and uses "all" instead. In the Anthropic Terraform provider's `anthropic_beta_bedrock_agent` resource (a Managed Agents agent on Amazon Bedrock), this exclusion list is `except.tools`, available under `client_tool_results` and `server_tool_results` in `web_fetch.url_sources`. Below, `lookup_docs` stands in for a custom tool's name.

```terraform
url_sources = {
  client_tool_results = {
    except = { tools = [{ name = "lookup_docs" }] }
  }
  server_tool_results = { all = {} }
}
```